Testing tool interactions is the practice of verifying that Claude uses an application's tools correctly in various scenarios. It applies to developers building with tool use on the Claude API, where tools are functions defined by a name, a description and an input schema. For a `get_weather` tool, a set of tests might include a plain question about one city, a request that asks for `celsius`, and an unrelated question that needs no tool, with the developer reviewing Claude's tool use in each case.